**Turning on logs before the test**

Marcus looks after cloud infrastructure for a regional grocery chain. He plans to test Claude's new access to Google Cloud this afternoon and wants to see the activity in Google's own logs, not only in Claude's Slack reply.

For a Claude Tag Google Cloud identity connection, where Claude trades a short-lived token for Google access, that evidence comes from Data Access audit logs. Google keeps these logs off by default, so Marcus has to enable them before he runs the connectivity check. He enables them for:

- the Security Token Service API, whose entry records the token exchange
- Cloud Storage, which the check calls to read a bucket's metadata
- the IAM Service Account Credentials API, if the connection acts as a service account

With the logs on, he starts a new thread in a channel where the connection applies and runs the check.